Suppose a job uses three million base input tokens, reads ten million tokens from the prompt cache and produces one million output tokens, and the total is $9. That sum is $3 for input at $1 per million, $1 for cache hits and refreshes at $0.10 per million, and $5 for output at $5 per million, which are the rates of Claude Haiku 4.5. Cache writes on Claude Haiku 4.5 would be extra, at $1.25 per million tokens for the 5-minute cache or $2 for the 1-hour cache.